Most of the articles a science journalist reads come with no data files at all. He has just checked one paper against its raw data with Claude, and he wants to carry some of that skepticism to studies he can't recompute.

Claude in Claude.ai can explain which red flags are worth investigating when a paper's raw data isn't available, such as methodological inconsistencies, suspiciously round numbers, or statistical choices that don't match the study design. He continues the verification conversation so that the lessons build on what was just found:

```
Based on what we found here, teach me what warning signs I should look for
when reading other papers in my field. What patterns suggest I should be
skeptical, even when I can't verify the raw data?
```